KC certification is Korea's product safety standard, and it is one of the regulatory requirements for which Lotte Homeshopping was integrating automated verification systems at the time of Anthropic's case study. The case study presents this work as in progress. Lotte Homeshopping is a Korean home shopping operator that uses Claude to power Moni, its AI assistant for quality assurance and partner support.